**We've decided to inspect the Claude Enterprise MCP tunnel client's traffic. What exactly does the forward proxy have to support?**

The tunnel client connects over WebSocket to `elm.relay.anthropic.com` and `maple.relay.anthropic.com`, and all calls share the connection. For those two hostnames, an inspecting forward proxy must meet four requirements:

* It allows the WebSocket upgrade over HTTP/1.1.
* It passes the `Authorization` and `X-Relay-*` headers without changes.
* It permits binary messages of up to 128 KiB.
* It forwards every binary message, ping, and pong with no added delay.

Also ask for no time or size limit on these connections, since closing one ends the calls on it.